**I turned on `OTEL_LOG_TOOL_CONTENT=1` in Claude Code. Am I right that results from MCP tools and web lookups end up in my traces now?**

You are, as of Claude Code 2.1.283. That version added the outputs of MCP tools, WebFetch and WebSearch to the `tool.output` OpenTelemetry span event. The condition is the one you have already met, since these outputs are included when this variable is set:

```
OTEL_LOG_TOOL_CONTENT=1
```

So look in the `tool.output` event on your spans for what an MCP tool, a WebFetch call or a WebSearch call returned.